A risk acceptance could one day arrive under an `action` value that your Security posture rules have never seen. Fields on Compliance API Activity Feed activities can gain new values, so a SIEM (security information and event management) pipeline should not drop an activity just because its `control`, `action` or `status` is unlisted. The same caution applies to spotting automatic changes: matching on a particular `actor.service` value is the approach to avoid, and the field to rely on is `actor.type`.